**Sorting failed batch requests into "fix" and "retry" lists with Python**

Some requests in a Message Batch, a group of Messages requests processed asynchronously by the Claude API's Message Batches API, can finish with the result type `errored`. That type means an error occurred and no message was created. The cause can be an invalid request or an internal server error. You aren't billed for such requests, but you still need their answers, and the two causes call for different handling.

Once the batch has ended, stream its results with the Python SDK, which reads them in memory-efficient chunks:

```python
import anthropic

client = anthropic.Anthropic()
batch_id = "msgbatch_01HkcTjaV5uDC8jWR4ZsDV8d"

needs_fix, can_retry = [], []

for result in client.messages.batches.results(batch_id):
    outcome = result.result
    if outcome.type == "errored":
        if outcome.error.error.type == "invalid_request_error":
            needs_fix.append(result.custom_id)
        else:
            can_retry.append(result.custom_id)
```

1. Branch first on `result.result.type`, shortened here to `outcome.type`, to select the failures.
2. Read the error kind from `result.result.error.error.type`. The name `error` appears twice in that path. The outer `result.error` holds the standard error shape.
3. Treat `invalid_request_error` as a problem in your input. Correct the request body before you send it again.
4. Treat any other value as a server error. The request can be retried directly, without changes.

Both lists store `custom_id`, the unique label you gave each request at creation. A loop counter would be unsafe, because results can be returned in an order that differs from the order of submission. Look up each original request by its `custom_id` when you prepare the next attempt.